Some OpenTelemetry collectors accept traces somewhere other than `/v1/traces`, for instance at `/ingest`. The Claude API supports this with a complete URL that it uses verbatim, with no path appended. That URL may have any path, but it has to share the scheme, host and port of the telemetry destination's `endpoint_url`, obey that parameter's other rules, and stay within 2,048 characters. You provide it as `traces.endpoint_url`.

```json
{
  "endpoint_url": "https://gateway.example.com",
  "workspaces": { "type": "all" },
  "traces": { "endpoint_url": "https://gateway.example.com/ingest" }
}
```